Getting Claude API access back before the month ends, after usage was paused for spending, depends on requesting a higher limit: an organization that moves to a higher usage tier has its access restored. Without that step, usage stays off until the calendar turns to the first of the next month at 00:00 UTC. The mechanism behind the pause is the monthly spend cap attached to the organization's tier.